**Can Salesforce in Claude help with pipeline reviews and forecast write-ups for leadership?**

It can do both. When a seller asks for a pipeline view, Salesforce in Claude builds an interactive dashboard that shows coverage by stage, the deals most likely to slip along with the reasons, and drill-down by account. Working from that dashboard, the seller can tell Claude to move a close date or change a stage, and Claude updates the record in Salesforce. Dashboards can be shared with leadership or with the team. For forecasts, Claude can draft the narrative in the format leadership expects. Sales leaders can also run these same views across their whole team.